**`aud`, `exp` and `jti` in a workload authorization grant**

`aud`, `exp`, and `jti` are three of the claims that an authorization server tests in a workload authorization grant, the JWT that a self-hosted Claude Managed Agents deployment signs to obtain an access token. `aud` has to hold the authorization server's own issuer URL. `exp` must not have passed. `jti` must be new. These tests are made on each request, alongside the other required checks such as the signature and the `typ` header.